**Can I get float16 out of Voyage AI? I assumed half precision was the usual middle ground.**

Half precision isn't among the choices. Voyage AI's `output_dtype` parameter, which sets the data type of returned embeddings, takes five values:

- `float`
- `int8`
- `uint8`
- `binary`
- `ubinary`

`float` is what you receive when you set nothing. Each embedding is then a list of 32-bit (4-byte) single-precision floating-point numbers, and this format has the highest precision and retrieval accuracy. Stay with it when finding the right document for Claude matters more than footprint.

The step down from `float` is an 8-bit integer format, followed by the bit-packed binary formats. Support for each type depends on the model, and the Atlas Embedding and Reranking API reference for creating text embeddings lists which models accept which.